**Understanding the tool before handing work to it**

Deciding which parts of a creative project should go to an AI tool is not possible while the tool itself is something you do not understand. For that reason, Claude Academy's AI Fluency for Creative Work course puts understanding the tool right after getting clear on the problem and before any work is assigned. The course calls this middle step of Delegation Platform Awareness.